The unnamed profile file in Anthropic Sandbox Runtime (srt) is an `O_TMPFILE` file that carries mount paths to bubblewrap on Linux when a sandbox profile is too large for the command line. It never receives a name, so between wrapping and execution it cannot be replaced by a sandboxed command, by a sandbox that another same-user process started with tmpdir writable, or by renaming a directory above `TMPDIR`. Sandboxes started by the library have their own PID namespace and a fresh `/proc`, which puts `/proc/<wrapping pid>` out of reach. An unsandboxed same-user process can still read a pending profile through `/proc`, though it could already read the wrapping process's memory.